**Q: We've long used Claude API federation rules with just `workspace_id` and never thought about service account membership. Does that change with `workspace_ids`?**

Yes. A federation rule mints an OAuth access token for its target, scoped to one workspace. For rules enabled via `workspace_ids` or `applies_to_all_workspaces`, the target service account must be a member of the workspace the token is scoped to. The account is implicitly a member of the default workspace, so that workspace already meets the requirement.

Rules carrying only the legacy `workspace_id` binding do not enforce this membership requirement, which is why it hasn't come up for you. Before relying on a rule enabled through either of the other two fields, confirm that the service account belongs to each workspace callers will choose.